How a Claude Enterprise MCP tunnel install finishes its shutdown depends on the tool that deployed it. Scaling the deployment to zero and waiting for the gateway pods to be deleted is shared with Helm, but two tools drop `helm uninstall`. One of them ends by deleting from the cluster the resources in the install's manifests: that is `kubectl apply`. The other needs automated sync disabled before anything else and ends by deleting the install's Application: that is Argo CD.